The founders of a podcast show-notes service have cloud credits in two places and plan to send their agents' model calls wherever the balance is larger. They regard the choice as a billing matter.

In self-hosted Claude Managed Agents, the choice also decides which features work. The `inference.provider` value names what answers the server's model calls: `anthropic` (the Claude API), `bedrock`, `vertex`, `foundry`, or `gateway`, a model gateway of your own that also has a `format` setting. Web tools, region pinning, model fallback, fast mode, and async tools differ among them. The founders should list the features their agents use and confirm each one before picking or switching, because a missing feature doesn't always produce an error. They should then read the chosen provider's own documentation, since support can also vary by model and by region.